A backfill script revisits old Claude conversations from a saved list of IDs. Some now begin mid-discussion, others return 404, and the script logs every 404 as "bad ID."

Retention may explain both. The Claude Compliance API's `GET /v1/compliance/apps/sessions/local/{session_id}/messages` endpoint (Claude Enterprise, sessions on users' machines) honors the retention period. When a session's earliest calls have aged past it, the transcript opens with a single placeholder whose `provenance.type` is `content_unavailable` and whose `reason` is `retention_elapsed`. The retained messages follow.

A 404 Not Found covers four situations: every call in the session has aged out, the session does not exist, it belongs to an organization the key cannot read, or zero data retention is in effect for it. A malformed session ID returns 400 Bad Request instead. The script should log a 404 as "unavailable" without assuming which cause applies.